Watching a teammate is the quickest route to learning a new way of working, so Anthropic's article on Slack recommends one public, company-wide show-and-tell channel to spread adoption. Its example comes from Salesforce, where thousands of members, as Slack Chief Product Officer Jaime DeLanghe counts them, trade skills, debugging tips and workflow tricks, and a sales trick can change how engineers work. That channel, public by default, is called How I Slackbot.